Version 2.0.0 of the Anthropic Python SDK (anthropic-sdk-python) was released on 2026-10-21 and added support for the new API version 2026-10-21. That addition was flagged as a breaking change. The release moved the package to a new major version, coming directly after 1.17.0, which had shipped one day earlier on 2026-10-20. The API version string and the release date of 2.0.0 are the same date.